**Workflow runs across a pause and unpause**

A workflow run that paused along with its agent on a self-hosted Claude Managed Agents server doesn't restart when the agent is unpaused. It stays paused, and the paused time counts toward its time limit. To continue it, message its session and ask the agent to resume the run. Should a run end after the unpause, at its time limit for instance, the agent can start a turn without a message. Prevent this by ending each session's runs and waiting until they leave the list of open runs.